Asking for 1,000 messages, the maximum, doesn't guarantee 1,000 per page from the Claude Compliance API's local session messages endpoint, which gives Claude Enterprise organizations transcripts of sessions on users' machines. The response size limit can cut a page short, whether `limit` is 1,000 or the default of 100. Counting messages is therefore the wrong stop condition, in the default oldest-first order and with `order=desc` alike. Keep requesting pages with the `page` parameter, and stop only on a `null` value for `next_page`.